Pressing Enter sends the typed message, provided Shift is not held, in the React chat component that the partner-built Zoom plugin in anthropics/knowledge-work-plugins provides for the Zoom Video SDK for Web. The condition is `e.key === 'Enter' && !e.shiftKey`, followed by `e.preventDefault()`, inside `handleKeyPress`. The newest message also stays visible, since each change to the `messages` state triggers a `useEffect` that runs this call:

```typescript
messagesEndRef.current?.scrollIntoView({ behavior: 'smooth' });
```

The scroll target is an empty `<div ref={messagesEndRef} />` at the end of the message list.